Mapping a command of the `ant` CLI to its Claude API endpoint is possible from the terminal alone. For listing agents, a beta resource, the request line is `GET /v1/agents HTTP/1.1` and the `Host` header is `api.anthropic.com`. The `beta:` prefix used on the command line does not appear in that path. These values show up on stderr, along with the other headers, when this command runs:

```bash
ant --debug beta:agents list
```